The build pipelines at Adaeze's game studio run on GitHub Actions. As organization administrator, she has to tell Anthropic which token issuer to trust and is unsure what address and label to enter.

Create Federation Issuer (`POST /v1/organizations/federation_issuers`) in the Claude API registers an OpenID Connect (OIDC) issuer for workload identity federation, and its standard example covers exactly GitHub Actions:

```json
{
  "issuer_url": "https://token.actions.githubusercontent.com",
  "name": "github-actions"
}
```

The `issuer_url` is the value matched against the `iss` claim of incoming JWTs, and the match must be exact. The `name` is a slug made of lowercase letters, digits and hyphens. It has to be unique within the organization, so if `github-actions` is already taken, Adaeze gets a 409. She sends the request with an OAuth access token that has the `org:admin` scope, because an Admin API key is not accepted.